**A pending `user.interrupt`: status and timing**

`user.interrupt` isn't applied the instant you send it to a Claude Managed Agents (beta) session. While it's pending, its `processed_at` timestamp, which is set when an event finishes processing, remains `null` (`None` in Python), and the session status remains `running`. The wait depends on what the agent is doing. A model response that's being generated is cut off immediately, whereas running tool calls can delay the point at which the interrupt applies.